Two Claude Code sessions on Jamal's machine both update a shared task file through his extension, and sometimes one overwrites the other's change. He tried a home-made lock file, which got left behind after crashes.

Compare-and-set, meaning a change that goes through only if nothing changed since the read, came to mods in Claude Code 2.1.333 (November 30, 2026). A mod is plugin code that uses the `$` API.

For files, `$.fs.stat` returns a `version`, and `$.fs.write` and `$.fs.remove` accept `ifVersion`. Jamal gets the version, prepares his edit, and passes that version as `ifVersion` when writing.

The mod's key store, `$.store`, works similarly. The mod reads a key with its version, then calls `set` or `delete` with `ifVersion`, and the call acts only while the key stands at that version.